**Count tokens with `"drop_block"`, Claude API. Are dropped thinking blocks counted? And where's the list of what got dropped?**

They aren't counted, and there is no list. Token counting on the Claude API leaves dropped thinking blocks out of the total, so the number covers the conversation without them. A block is dropped under `prefix_mismatch_behavior: "drop_block"` when it fails the prefix check, for example because content before it changed after Claude produced it.

The list you're thinking of is `input_transformations`, and token counting doesn't return it. That array appears beside `usage` on a Messages response from a model that supports thinking, when you send the beta header `anthropic-beta: thinking-binding-controls-2026-08-01`. Its entries give a `type`, `path` and `reason`, such as `thinking_dropped`, `messages.1.content.0` and `prefix_binding_mismatch`. To learn which blocks were dropped, read it from a Messages response.